The `anthropics/financial-services` repository (Claude for Financial Services) contains two kinds of components. The first is a set of named, end-to-end workflow agents, such as the Pitch Agent, Market Researcher and GL Reconciler. Each ships both as a Claude Cowork plugin and as a Claude Managed Agent template deployed via `/v1/agents`. The second is vertical plugins, which bundle the underlying skills, slash commands and data connectors by financial-services vertical and can be installed without a full agent.